**In theme-factory's Tech Innovation theme, I assumed the cyan was the main accent since it's called "Neon." Is that how it's set up?**

No, the main accent is the blue. In the Tech Innovation theme from the theme-factory skill in Anthropic's anthropics/skills repository, Electric Blue (`#0066ff`) is labeled "Vibrant primary accent". Neon Cyan (`#00ffff`) has a different role and is labeled "Bright highlight color".

A presentation that follows the theme would therefore use `#0066ff` wherever it needs its primary accent and bring in `#00ffff` for highlights. These two sit in a four-color palette alongside Dark Gray (`#1e1e1e`) and White (`#ffffff`).